**Building a countdown command in a Claude Code mod**

A `/countdown` command in a Claude Code mod has to take a number of seconds, tick once a second, stop at zero and announce the end. Its JavaScript hook, registered with `on('command.run', { command: 'countdown' }, async ($, e) => ...)`, finds the typed number in `e.args` and returns `{}` so the transcript stays empty. The announcement is `$.ui.toast('Time is up')`. Ticking comes from `$.clock.every`, and stopping from the timer's `cancel` method.

```javascript
const timer = $.clock.every(1000, () => {
  left -= 1
  if (left === 0) {
    timer.cancel()
    $.ui.toast('Time is up')
  }
})
```